**Q: Our team reaches Claude through Google Cloud, the Anthropic managed option. What does the request look like there for removing a workspace from a telemetry destination's list?**

On Google Cloud (Anthropic managed), the DELETE request goes to `claude.googleapis.com`, under your project's `locations/global/claudeOrganization/invoke` path, and authenticates with an access token from `gcloud`:

```bash
curl https://claude.googleapis.com/v1/projects/$ANTHROPIC_GOOGLE_CLOUD_PROJECT/locations/global/claudeOrganization/invoke/v1/organizations/telemetry_destinations/$DESTINATION_ID/workspaces/$WORKSPACE_ID \
    -X DELETE \
    -H 'anthropic-version: 2026-10-21' \
    -H "Authorization: Bearer $(gcloud auth application-default print-access-token)"
```

Fill in `$ANTHROPIC_GOOGLE_CLOUD_PROJECT` with your project, `$DESTINATION_ID` with the destination's `tdst_...` ID, and `$WORKSPACE_ID` with the `wrkspc_...` ID to remove. After `invoke`, the path is the standard Remove a Telemetry Destination Workspace path. Removal from an `include` list stops the workspace's spans going to the destination, and removal from an `exclude` list starts them.